The instructions written for a parking-garage app's coding agent say "the project is in `/workspace/repo`". Its developer needs the GitHub code to land in exactly that folder, and his stopgap has been rewording the instructions to make the agent look around first.

In Claude Managed Agents, the developer chooses where a mounted repository appears in the session. The Go SDK field is `MountPath` on `anthropic.BetaManagedAgentsGitHubRepositoryResourceParams`:

```go
OfGitHubRepository: &anthropic.BetaManagedAgentsGitHubRepositoryResourceParams{
    URL:                "https://github.com/org/repo",
    MountPath:          anthropic.String("/workspace/repo"),
    AuthorizationToken: "ghp_your_github_token",
},
```

This fragment goes inside an element of the `Resources` slice passed to `client.Beta.Sessions.New`. The three fields are not written the same way. `MountPath` is wrapped in `anthropic.String(...)`, while `URL` (the repository's address) and `AuthorizationToken` (the GitHub token) are assigned as plain strings.